An engineering manager, Oskar, has asked a junior colleague to build a Claude Code plugin with a guided command, and he wants to know the stages so he can check in at sensible points.

The `/plugin-dev:create-plugin` workflow in Anthropic's plugin-dev toolkit has eight phases:

1. **Discovery** establishes the plugin's purpose and requirements.
2. **Component Planning** determines the needed skills, commands, agents, hooks and MCP.
3. **Detailed Design** specifies each component and resolves ambiguities.
4. **Structure Creation** sets up the directories and manifest.
5. **Component Implementation** creates each component using AI-assisted agents.
6. **Validation** runs plugin-validator and component-specific checks.
7. **Testing** verifies that the plugin works in Claude Code.
8. **Documentation** finalizes the README and prepares for distribution.

Oskar might review after Detailed Design, before any directories exist, and again after Testing. MCP here stands for Model Context Protocol.